A test-driven development (TDD) prompt for a Claude Code cloud session works best when it lists concrete requirements and asks for the tests before the implementation. A cloud session runs on cloud infrastructure without your active supervision, and the tests give Claude clear criteria to work toward. This example adds rate limiting to an endpoint:

```
Add rate limiting to the /api/search endpoint.

The rate limiter should:
- Allow 100 requests per minute per API key
- Return 429 status when limit exceeded
- Reset limits after 60 seconds
- Track different API keys independently

Use a TDD approach: write comprehensive tests first, then implement the rate limiting logic to pass them.
```